An insurance company's backend team has been told that its claims-summarising service, written in C#, will use Claude through Bedrock. Marcus, the engineer assigned, has begun sketching his own adapter class, assuming that Anthropic's C# libraries have nothing for that platform.

They do. `Anthropic.Bedrock` is the Bedrock provider package of the Anthropic C# SDK, that is, the package dedicated to that platform. It sits in the anthropics/anthropic-sdk-csharp workspace alongside `Anthropic`, the core SDK, so Marcus should look at it before writing an adapter by hand.

He should take care with the name. The workspace also contains `Anthropic.Aws`, which is the AWS provider and a distinct package; the one labelled for Bedrock is `Anthropic.Bedrock`. For its release notes and version history, Marcus goes to the changelog kept by `Anthropic.Bedrock`, because each package in the workspace maintains its own.